During code review at a fitness-app company, someone spots a very short tool entry in the Python setup for a workout-report agent and asks whether it is incomplete:

```python
tools=[{"type": "agent_toolset_20260401"}]
```

The entry is valid in Claude Managed Agents (beta), because `default_config` is optional. Leaving it out has a consequence, though. The agent toolset is enabled with the default permission policy, `always_allow`, so its calls run without a check.

Amazon Bedrock is the exception. A toolset that a request sends there with no policy gets `auto`, where the server determines whether to allow, deny or ask. It gets `always_ask` where `auto` isn't available.

If the team wants something other than the default, it can state the policy, for example `"default_config": {"permission_policy": {"type": "always_ask"}}`, which makes each call wait for approval.